**Q: Claude Tag runs in the cloud, so I assume our server-managed settings cover it like other cloud sessions?**

That assumption is wrong. Claude Tag sessions do run in cloud environments, but they don't receive server-managed settings, the Claude Code policy that an organization delivers from the claude.ai admin console or a self-hosted Claude apps gateway.

One route still reaches them. When Claude Tag sessions run in a self-hosted environment, they read the managed settings file (`managed-settings.json`) in the runner image, so policy placed in that file applies to them there. For configuring Claude Tag itself, use the Claude Tag admin settings rather than server-managed settings.